# How to Set Up, Test and Format the Anthropic SDK for Go

The Anthropic SDK for Go provides access to the Claude API from Go applications, and its source lives in the GitHub repository anthropics/anthropic-sdk-go. These steps follow the repository's CONTRIBUTING.md.

**1. Prepare the repository.** Run the bootstrap script first and the lint script second. Together they install all the required dependencies and build the SDK. You can also install Go 1.25+ manually.

```sh
$ ./scripts/bootstrap
$ ./scripts/lint
```

**2. Add an example if you want one.** Create the file `examples/<your-example>/main.go`, replacing the placeholder with a name of your own. The file declares `package main` and contains a `main` function:

```go
package main

func main() {
  // ...
}
```

Run it by pointing `go run` at its directory:

```sh
$ go run ./examples/<your-example>
```

**3. Run the tests.** Most tests need a mock server set up against the OpenAPI spec. The mock server is steady, found at github.com/dgellow/steady. The first command below sets it up, and the second runs the tests:

```sh
$ ./scripts/mock
```

```sh
$ ./scripts/test
```

**4. Format the code.** The library uses gofmt, the standard Go code formatter, and the repository has a script for it:

```sh
$ ./scripts/format
```